**Q:** With `allowWrite: ["/"]` in srt on Linux, why does `ln` from `/tmp` to `/home` fail?

**A:** Pinning creates a boundary there. Anthropic Sandbox Runtime (srt) pins ancestors of protected paths by making them mountpoints. With `allowWrite: ["/"]`, pins reach every ancestor, including other allowed write roots: given `allowWrite: ["/", "/work"]` and a protected path inside `/work`, `mv /work /work.bak` fails with `EBUSY`. The pins stop below the top-level directory, which is bound writable over them and becomes a filesystem boundary. Moving or linking between two top-level directories, such as `/tmp` and `/home`, therefore hits `EXDEV` ("Invalid cross-device link"). `mv` falls back to a copy; `ln` and a raw `rename(2)` do not.